**Quick list, please: which Anthropic products does HIPAA readiness for the Claude API leave out?**

Among Anthropic's own products, these are excluded:

- **Claude Code**, which is not covered under HIPAA readiness.
- **Consumer plans**: Claude Free, Pro, Max, and Ultra.
- **The Claude Console interface**. You can enable HIPAA readiness from Console settings, but processing protected health information (PHI) through the Console is not covered.

Enterprise Frontier Safeguards (EFS) is also outside your Business Associate Agreement (BAA), so don't send PHI to a workspace that uses it. On the Claude API itself (`api.anthropic.com`), coverage applies to the features that Anthropic's feature eligibility table lists as eligible, and your signed BAA is the official source of truth.